List Work Items is the endpoint for looking up a work item's ID in self-hosted Claude Managed Agents (beta), for example before sending a stop request. It authenticates with the environment key, passed as a bearer token, and it rejects the organization API key. The header looks like this:

```
Authorization: Bearer $ANTHROPIC_ENVIRONMENT_KEY
```